The Archive Workspace endpoint belongs to the beta organization API of the Claude API. It archives a single workspace in an organization. The HTTP method is POST, and the path is `/v1/organizations/workspaces/{workspace_id}/archive`, where `{workspace_id}` is replaced with the ID of the workspace being archived.

```
POST /v1/organizations/workspaces/{workspace_id}/archive
```